**Our ops team repeats the same manual steps over and over, and frankly everyone is tired of it. Someone mentioned Major. Does it do anything for that kind of chore?**

That is one of the uses Major advertises. Major is a Claude-powered platform for building internal apps, workflows, and AI agents, and its Claude Marketplace listing offers to "Hand off repetitive work". The listing says manual processes can be turned into workflows and agents, and it makes two claims about them: they run on a schedule, and they work the same way every time. Operations teams are among the users that the listing names.